Dmitri administers a group of Linux build machines where developers run Claude Code. He has two wishes: that processes launched by the coding agent be walled off from the machine's other processes, and that one session cannot invoke scripts an unlimited number of times.

Claude Code 2.1.98 addressed both, each through an environment variable. First, it added subprocess sandboxing with PID namespace isolation, a Linux feature that gives processes their own separate set of process IDs. This sandboxing has two conditions: it is for Linux, and it applies when `CLAUDE_CODE_SUBPROCESS_ENV_SCRUB` is set. Second, the release added `CLAUDE_CODE_SCRIPT_CAPS`, which limits script invocations per session. Dmitri sets the first variable on the Linux machines to get the isolation and uses the second to cap how many script invocations a session may make.